The ip-legal clearance skill in Anthropic's claude-for-legal repository has fixed memo wording for a trademark triage with no search behind it. The memo states "No database search was run." It goes on to say that the triage did not hit TESS, Solve Intelligence, Descrybe, CourtListener, state registries, Madrid/WIPO, or any common law or unregistered-mark sources. It then says that a knockout or full search across those databases is required before any conclusion about availability.